An organization can cap what Claude does in Claude Meetings with other external guests at one of three levels: only transcribing, answering once a member approves, or answering. The Claude Compliance API writes these as `"only_transcribes"`, `"asks_first"` and `"answers"`, and the optional `current_value` and `previous_value` fields may also hold `"unspecified"` or null. If `previous_value` comes back null, no limit had been set for the organization and the default was in force. The change appears through `GET /v1/compliance/activities`, within a `ClaudeOrganizationSettingsUpdated` activity's `updates`, with the `type` `claude_meetings_guest_call_limit`.